A titling or beneficiary value that only one system reported is unconfirmed, and the brief shows it that way: the reporting system's name sits next to the value in the "Actual titling / beneficiary" cell for that account. The reasoning is that agreement between two systems verifies something, whereas one system filling in for an absent one verifies nothing extra. This rule comes from the estate-and-tax-brief skill in Anthropic's Claude for Financial Advisors plugin.